**When Claude Code analytics cannot be switched back on**

In one kind of Claude Code session, usage analytics, error reports and session quality survey ratings do not go to Anthropic, and no setting exists to re-enable them. An administrator looking for an option to restore them will not find one, because the block comes from the credential used to sign in. This is the behavior of a session that is signed in through the Claude apps gateway.